A paralegal signs in to Claude Desktop on third-party (3P) through her firm's identity provider. The browser tab says "Connected", yet the app reports that the sign-in failed. A colleague trying the same LLM gateway gets `Token exchange failed (HTTP 401)`. The firm's administrator starts looking for where to paste the client secret that the identity provider generated.

Both symptoms usually share one cause: the identity provider's application was registered as a confidential (Web) client, a type that expects a client secret. Claude Desktop is a public PKCE client and doesn't send one, so the exchange fails. The administrator's remedy is on the identity provider's side: register a public/native client instead, which is **Native Application** in Okta or the **Mobile and desktop applications** platform in Entra ID. A new application may be needed, since the type generally can't be changed after creation.